**Plenty of cases in my noisy Claude API eval never tell the prompt variants apart. May I drop them while I iterate?**

You may, on one condition: finish with a confirming run on the full case set. Trimming to the discriminating cases, the ones that separate the variants being compared, is a legitimate response when the noise floor is too large for your decision. The trimmed set is for iteration only. Look at the other levers first, because this one comes last in the cost order. More repetitions per case are cheapest, more cases follow, then a pairwise or continuous metric in place of a binary one, and finally trimming with that full-set confirmation.